**Lab exercise: add a units reminder to a Python weather agent**

*Goal.* Using the beta tool runner in the Claude Python SDK, send Claude the instruction "Report temperatures in Celsius." after every tool-call turn. Assume that `client` is an `anthropic.Anthropic()` instance and that `get_weather` is a tool defined with `@beta_tool`.

*Constraints.*

1. The loop must finish on its own when Claude stops calling tools.
2. The loop must not exceed ten iterations.
3. Tools may run only on turns whose stop reason is `tool_use`.

*Solution.*

```python
runner = client.beta.messages.tool_runner(
    model="claude-opus-5-6",
    max_tokens=1024,
    max_iterations=10,
    tools=[get_weather],
    messages=[{"role": "user", "content": "What's the weather in Lisbon?"}],
)

for message in runner:
    if message.stop_reason != "tool_use":
        continue

    tool_response = runner.generate_tool_call_response()
    if tool_response is not None:
        runner.append_messages(
            message,
            tool_response,
            {"role": "user", "content": "Report temperatures in Celsius."},
        )
```

*Marking notes.* The `continue` and the `None` check meet the first constraint, because state stays untouched when there is no tool call and the runner can exit. `max_iterations=10` meets the second.

The stop reason test meets the third. `generate_tool_call_response()` computes the tool result by running the turn's calls, and it does so even when the turn stopped with `schema_enforcement_failed`, the stop reason that models later than Claude 5.5 can give when a response doesn't match your schema.

A frequent wrong answer passes only the reminder to `append_messages()`. That call makes the runner skip its own append for the iteration, so neither the assistant message nor the tool result enters the history. Keeping the conversation valid is now your job, which is why `message` and `tool_response` come first in the argument list.